**Q: What has to change together to cut an agent's MCP connections for just one Claude Managed Agents session?**

Two fields in one `agent_with_overrides` request: `tools` and `mcp_servers`. An agent's `tools` can contain `mcp_toolset` entries that reference its MCP servers. If such an entry is still in the session's effective `tools`, clearing `mcp_servers` returns 400. Override `tools` with a list that leaves those entries out, and clear the servers in the same call. In Python, where `tools_without_mcp` holds the agent's remaining tools:

```python
session = client.beta.sessions.create(
    agent={
        "type": "agent_with_overrides",
        "id": agent.id,
        "tools": tools_without_mcp,
        "mcp_servers": [],
    },
    environment_id=environment_id,
)
```

That list replaces the agent's tools in full, so include everything the session needs. Clearing `tools` completely returns 400 if the session has skills, which require the `read` tool.